**Q: I thought the Claude Agent SDK gave me two choices for a multi-step job: one agent, or a lead agent with helpers. Is there anything else?**

There is a third choice. The Claude Agent SDK can run a multi-step task as a single agent, as subagents (workers that a lead agent spawns), or as a dynamic workflow (a script that the Claude Code runtime executes).

One question separates them: who holds the plan? With a single agent or with subagents, Claude holds the plan in its context and picks each step turn by turn. With a dynamic workflow, the plan is written into a JavaScript orchestration script, and the script drives the run. Dynamic workflows need Claude Code v2.1.154 or later, which the Python package `claude-agent-sdk` bundles from version 0.2.90.